A contractor has finished her work for a construction company, and the Owner of its Claude Team organization wants her off the project schedule she was invited to. Owners on Team and Enterprise plans can review and remove outside people from a Claude artifact:

1. Go to Organization settings > Artifacts.
2. Under Published artifacts, find the artifact marked Shared outside.
3. Open its menu and select "Manage outside access."
4. Select the remove button next to the person.
5. Confirm with "Remove access" or "Remove invitation."

The Owner also hoped to lower a second contractor's permissions while there. That isn't possible in this view, because Owners can remove people but can't change the access level they have.